A Claude Code user cannot have two plugin marketplaces that share a name. A marketplace is the JSON catalog that lists plugins and where to fetch each one, and its author picks what it is called. If two authors choose the same name, one user can't have both catalogs, so an author should go for a name that others probably won't use. That value is set in the top-level `name` field of `.claude-plugin/marketplace.json`, as in `"name": "your-marketplace"` with the placeholder replaced.